**Overnight, `cache_read_input_tokens` went from a healthy number to 0 on our Claude API calls. Nobody admits to changing anything. What tool do I reach for?**

Turn on cache diagnostics. The `usage.cache_read_input_tokens` field can show you that nothing was read from the prompt cache, but a zero there carries no hint about the cause. Cache diagnostics fills in the missing half: the API compares your new request with the previous one and reports where the two diverged. To use it, include a `diagnostics` object on each request and put the prior response's `id` in `diagnostics.previous_message_id` (`null` on the first turn). You can then repair the part of the prompt that actually changed, with no trial and error.